**Q: Token use worries me. Are Claude Code dynamic workflows something I have to opt into on Enterprise, and can I keep them away from just our contractors' group?**

They are on for your whole organization by default. Dynamic workflows let Claude run large engineering tasks, such as migrations, audits, and codebase-wide bug hunts, from start to finish in one session. A single run can last for hours and use more tokens than a typical session, so decide which roles should have access.

For members on custom roles, the capability is additive like any other: a role must grant it before they can use it. To restrict the contractors, leave "Claude Code dynamic workflows" off in their role, and confirm that no other custom role they hold grants it.